**Using `threads.events.stream` as a context manager in Python**

`threads.events.stream`, under `client.beta.sessions` in the Python SDK, connects to the event stream of a single Claude Managed Agents (beta) session thread. It is used in a `with` block and takes the thread ID plus `session_id`. The loop below writes out the text blocks of each `agent.message` event and exits on `session.thread_status_idle`, when the agent is awaiting input. Earlier events are not replayed.

```python
with client.beta.sessions.threads.events.stream(
    thread.id,
    session_id=session.id,
) as stream:
    for event in stream:
        match event.type:
            case "agent.message":
                for block in event.content:
                    if block.type == "text":
                        print(block.text, end="")
            case "session.thread_status_idle":
                break
```